Choosing sites for a study, or verifying an investigator, requires knowing who runs trials in a therapeutic area and where. Claude can report the names and roles of principal investigators, the institutions they are affiliated with, the locations of their facilities and the trials connected to them. A request such as "Find principal investigators at academic medical centers conducting immunotherapy trials" fits this purpose. The ClinicalTrials.gov connector for Claude handles it with the `search_investigators` tool.